Enterprise admins were promised notice before their organizations' default permission mode in Claude Code changed. Anthropic made that commitment on August 7, 2026, when it also said the change was planned for the coming month. At that date, Enterprise users and people reaching Claude Code through the Claude API still had to opt in to get the mode in question, unlike the Pro, Max, Ultra, and Team plans for which it was announced as the default. The mode was auto mode, which uses a classifier to check tool calls in place of permission prompts.